**Q: My system prompt has a long list of banned habits, one line per annoyance. I assume I need to keep naming each one for Claude Fable 5?**

You generally don't. Instruction following in Claude Fable 5 has improved to the point where a brief instruction steers most behaviors, so spelling out every behavior by name is unnecessary.

Verbosity is a good example. You could separately prohibit surveys of unused options, lengthy root-cause explanations, heavily structured PR descriptions, and comments that narrate the next line. One short instruction about brevity works just as well on Claude Fable 5 as that whole list. Checkpoints in long-running workflows follow the same pattern: a compact statement of when to pause for the user is enough, with no need to catalog each case.